Quality band, cost margin and mechanism are the three adoption gates of an eval-driven cost-reduction search for a Claude-powered app. They apply to any candidate change, whether a prompt edit, an effort cut or a model swap. All three have to pass for the candidate to be adopted, so two out of three is a rejection. Timing is part of the rule: the gates are registered before round 1, ahead of any results.